A port becomes "a defect factory" when the target language silently returns undefined for an out-of-range index that would have raised in the original language. The remedy is to identify what the original does, whether it raises, returns a sentinel or has undefined behavior, and reproduce that explicitly in the translation. This guidance is an example row on out-of-bounds indexing in the RULEBOOK.md template of Anthropic's Claude Code Migration Kit.